An open-source maintainer publishes a Python package that writes docstrings with Claude, and other people install it into their own programs. While adding support for the `anthropic` Python SDK 1.x, he considers putting a one-line global redirect in the package's `__init__.py` to skip editing imports.

The redirect in question, `httpx2.alias_httpx()`, changes what `import httpx` and `import httpcore` return for the whole process. It is for applications only and should never be placed on a library's import path on behalf of that library's users.

A library edits its imports so that objects handed to the SDK come from `httpx2`, the fork that 1.x is built on. Where a module uses `httpx` solely for the SDK, one line changes:

```python
import httpx2 as httpx
```

Modules that also contact other services with `httpx` import both packages and switch only the SDK-bound objects.